Bedrock is not the only way to use Claude's Messages API on AWS. Alongside Amazon Bedrock and Amazon Bedrock (bedrock-runtime), a third AWS offering appears under a separate name among the seven supported platforms. It accepts direct prompting through the Messages API for all models, with the status Available, matching what the two Bedrock entries have. That third offering is Claude Platform on AWS.